Just one of the 46 proposals in the Model Context Protocol (MCP) index of Specification Enhancement Proposals (SEPs) has been accepted but still awaits its reference implementation. The other 45 are marked Final. Across the whole list, a proposal's type is one of three values: Process, Standards Track or Extensions Track. The lone proposal with Accepted status belongs to the Process type, dates from 2026-09-17, deals with updates to the release cycle, and is numbered SEP-3398, titled "Release Cycle Updates".